**Q: I tried pulling our role list from the Claude API and got back something about a parent organization being required. I have no idea what it's telling me. Help?**

You hit the error code `parent_organization_required`, which the List RBAC Roles endpoint (`GET /v1/organizations/rbac_roles`) can return with HTTP status 400. It means the endpoint serves only organizations that belong to a parent organization, and the organization you called it for belongs to none.

The code is the value of `error.details.error_code` in the response body. It differs from the endpoint's other 400 code, `organization_type_not_supported`, which concerns the organization's type: the RBAC Roles API is available to Claude Enterprise organizations only.